**Q: 409 on the environment when running the road trip planner quickstart's setup. Why?**

The name is already taken. Environment names in Claude Managed Agents are unique per workspace, and `quickstart-roadtrip-planner-env` already exists in yours, usually left by an earlier run of this quickstart's old setup. The road trip planner's `./agents/setup.sh` (in anthropics/claude-quickstarts) provisions resources with the `ant apply` command, and `ant apply` can't adopt that existing environment, so setup stops with the 409.

Either of two fixes works. You can change `name` in `environments/roadtrip-planner.yaml` and re-run the script, or you can archive the old environment in the Console first and then run setup.

```bash
./agents/setup.sh
```